**Bounding a run that spawns subagents (Claude Agent SDK)**

Keeping a tree of subagents (agent instances spawned for subtasks) from growing too far begins with a version check. Older Claude Agent SDK releases lack some of the caps or use other defaults, so an application should be on at least Python SDK v0.2.127 or TypeScript SDK v0.3.219, which bundle Claude Code v2.1.219 or later. From there, three controls are available. Nesting is capped by `CLAUDE_CODE_MAX_SUBAGENT_SPAWN_DEPTH` and simultaneous subagents by `CLAUDE_CODE_MAX_CONCURRENT_SUBAGENTS`, both passed in `env`. Total spend is capped by a query option, `maxBudgetUsd` in TypeScript or `max_budget_usd` in Python.